**Moving our Managed Agents client from cloud environments to a self-hosted sandbox. Does my `requires_action` handling carry over unchanged?**

Most of it does. When `session.status_idle` arrives with `stop_reason.type` `requires_action`, the agent is waiting on your client, so you send what it needs (a `user.tool_confirmation` or a `user.custom_tool_result`) and remain in the stream loop.

Self-hosting adds a check in front of that: confirm that a call is really waiting for an answer. On a self-hosted sandbox, a `requires_action` idle with nothing to answer means the worker failed the work item it had claimed. A loop that just continues will then wait indefinitely. Surface the failure, fix the worker host, and send `user.interrupt` to re-queue the work.